**Q: A colleague told me the stream object is useless once the `async with client.messages.stream(...)` block ends, so I have to fetch the final message inside it. True?**

Not quite. The Anthropic Python SDK lets you call `await stream.get_final_message()` outside the context manager, on one condition: the entire stream must have been consumed inside it. A loop that runs over every event to the end satisfies that. A loop that breaks out partway doesn't meet the condition.

```python
async with client.messages.stream(
    max_tokens=1024,
    messages=[{"role": "user", "content": "Say hello there!"}],
    model="claude-sonnet-5-6",
) as stream:
    async for event in stream:
        if event.type == "text":
            print(event.text, end="", flush=True)

accumulated = await stream.get_final_message()
print("accumulated message: ", accumulated.to_json())
```